**What does a code intelligence plugin actually give Claude in Claude Code?**

*I keep seeing these "LSP" plugins for Claude Code. What changes once I have one running?*

Two things. A code intelligence plugin connects Claude Code to a language server for one language over the Language Server Protocol (LSP), and while that server runs, Claude gains diagnostics after edits and code navigation by symbol. Diagnostics means the server's errors and warnings reach Claude after it changes a file the server handles. Navigation means Claude finds definitions and references by symbol rather than by text search.

Both depend on the session type. The plugins work in terminal sessions; in cloud sessions Claude Code doesn't start plugin language servers, so Claude gets neither capability there.